Price movement, discount depth, restock size, and campaign budget are the four quantities capped when a business-facing agent proposes a change, and a separate list of protected fields is off limits to every change. Each cap is tested against the resulting state, not merely the request. These are the merchant agent guardrails that Ali Shazal and Matthew Koen describe in Anthropic's commerce agents guide, published on September 2, 2026.